A project that brings its own HTTP client to the Claude API has no use for the dependencies of the default one. The Anthropic Java SDK is packaged with that case in mind, keeping the OkHttp-dependent code apart from the core logic. The result is three artifacts: `anthropic-java-core` without OkHttp, `anthropic-java-client-okhttp` with it, and `anthropic-java`, which depends on both.